Forcing an agent to write plan files, re-read after each edit and run the full test suite after each change sounds like a recipe for high spend. A cost-reduction search on a Claude app tested that belief by stripping such instructions from a prompt's opening text, with a cut of roughly 32% as the point prediction. No saving appeared, and the two cleanup configurations both landed higher than the top of their pre-registered 80% cost intervals. The instructions involved are known as turn-inflating ritual in a dated opener.